**Q: New to reading these Claude API cost reports. How can I tell which changes were really tested and which are just suggestions?**

Look at the tag. Every entry under proposed changes in a `/claude-api cost-optimize` report carries one of three labels: "applied and measured", "proposed", or "needs an eval".

An "applied and measured" change was run, so it reports the expected cost per task next to the measured cost per task and says whether the pass rate held. A "proposed" change has not been applied, for example because the measurement runs weren't approved. "Needs an eval" marks a change, such as a tradeoff that exchanges cost for model capability, that is waiting on an evaluation of output quality before it can be measured.